An online auction site uses Claude account login and wants a fresh login before a bidder changes payout settings. The developer added the usual parameters for forcing a new login, but in testing no new sign-in was demanded.

That result is expected with signing in with Claude (in beta). Neither `prompt=login` nor `max_age` makes the person sign in to Claude again, so the auction site can't depend on them for reauthentication.

What the site can do is find out how recent the login is. The `auth_time` claim tells the app when the person last signed in. The developer requests the `openid` scope to receive an ID token, the token that identifies the person, and reads `auth_time`. The site's own logic then decides whether that time is recent enough for the payout change.